`vault.deleted` is accompanied by credential-level events: Claude Managed Agents (beta) also emits one `vault_credential.deleted` webhook event for every credential the vault held. A vault is the collection of credentials tied to one end user. `vault.archived` follows the same pattern, bringing a `vault_credential.archived` event for each underlying credential. As a result, a credential-level archived or deleted event has two possible causes, an action taken on that credential directly or the same action taken on its vault.